**Q: My impression is that Anthropic's 2026 Agentic Coding Trends Report treats coding agents as still experimental, with real production use expected only in 2026. Is that right?**

No, the report places that shift a year earlier. According to Anthropic's 2026 Agentic Coding Trends Report, 2025 was the year coding agents changed status. In its words, "In 2025, coding agents moved from experimental tools to production systems that ship real features to real customers." By Anthropic's account, then, the agents were already delivering features that reached actual customers during 2025. The report describes that move as something that has already happened, and it uses 2026 as the year for its predictions: eight trends that Anthropic expects to define agentic coding.